**What "approve again" asks a developer to do**

"Approve again" is a recurring instruction for changes to a Linked billing app that customers already use. Linked billing, in beta on the Claude API, bills Claude usage to a customer's own Claude organization. The instruction means sending the customer through the same approval that they completed when they first linked. The developer uses the customer's existing user profile and doesn't unlink them first. "Link again" is a different term: it points to the procedure for linking a customer again, which covers each case.